**I was told `-r` in `ant` only affects successful responses, so error strings always keep their quotes. Still true?**

Not since version 2.7.0 of the Anthropic CLI. From `ant` 2.7.0, `-r` (`--raw-output`) also removes the quotes from a string that you select from an error response with `--transform-error`. That flag is the error-side counterpart of `--transform`: it applies a GJSON path to the error response.

```sh
# replace <path> with a GJSON path that selects a string in the error response
ant beta:agents retrieve --agent-id agent_01... --transform-error '<path>' -r
```

Unquoting applies when the selected value is a string, following jq semantics. If a script depends on the bare error string, make sure every machine that runs it has `ant` 2.7.0 or later.